A team building an internal admin panel for an accounting firm wants one screen where staff can see the firm's packaged agent know-how, add to it, revise it and retire it. Before designing the screen, the developer needs to know which operations the backend can call.

The Claude Platform Skills API covers this. A skill is a package of agent instructions written in a `SKILL.md` file, and the API manages skills and their versions through eight endpoints under `/v1/skills`. Four act on skills and four act on versions, with the same verbs in each group: create, list, get and delete.

```
POST   /v1/skills
GET    /v1/skills
GET    /v1/skills/{id}
DELETE /v1/skills/{id}
POST   /v1/skills/{id}/versions
GET    /v1/skills/{id}/versions
GET    /v1/skills/{id}/versions/{version}
DELETE /v1/skills/{id}/versions/{version}
```

The panel maps naturally onto two levels: a table of skills, and a version history inside each one.